**Q: My understanding is that Claude in Google Sheets only gives advice, and I'd have to paste its suggestions into the cells myself. Have I got that right?**

No. With the Claude for Google Workspace add-on, in public beta as of October 6, 2026, Claude can make changes directly in the file. It has three abilities with the Google Docs, Sheets, or Slides file you have open: it can read the file, it can see what you have selected, and it can edit the file itself. If you highlight a range of cells in a spreadsheet, Claude can see that selection. Direct editing does come with a check by default: in the Ask before edits mode, Claude waits for your approval of each change.